**I use Claude Code on Amazon Bedrock with `aws-vault`. While I'm still finishing the browser login and MFA prompt, it fails with `AWS default-chain credential resolve timed out`. Help?**

Claude Code waits a limited time for the AWS default credential provider chain to produce credentials, and the default is `60000` milliseconds, or one minute. A browser-based SSO sign-in with MFA through a wrapper like `aws-vault` can legitimately take longer, which is the reason to raise `CLAUDE_CODE_AWS_CHAIN_RESOLVE_TIMEOUT_MS`. This example allows three minutes:

```bash
export CLAUDE_CODE_AWS_CHAIN_RESOLVE_TIMEOUT_MS="180000"
claude
```

The variable requires Claude Code v2.1.207 or later. It applies on Amazon Bedrock, Claude Platform on AWS and the Mantle endpoint.